**Q: I submitted a Message Batch on Claude Opus 5.6 with `max_tokens` at 200,000 and the 300k beta header. Submission looked fine, then the request came back failed. What happened?**

Claude Opus 5.6 doesn't accept more than 128,000 output tokens in a request, and the same is true of Claude Sonnet 5.6. The `output-300k-2026-03-24` header, which enables the extended output beta on the Message Batches API, doesn't change that for these two models.

The delay you saw is expected: the error might not surface until the batch ends, so a clean submission is no proof that the request is valid. Either keep `max_tokens` at 128,000 or below, or switch to a model that supports extended output, such as Claude Opus 5.5.